**I'm a bit puzzled. In Claude Code's code-modernization plugin, agents pull the business rules out of my legacy code and another agent double-checks the citations. Why does it still want a human to go through them?**

Checking a citation and judging a rule are different jobs. Agents mined the business rules, and a second agent checked every citation, but only someone who knows the business can say whether a rule is *right*. The code may truncate a value, yet whether that truncation is intended or a defect is a business question. A threshold may sit plainly in the code while nobody has confirmed it is still the policy. The plugin's `modernize-review` command exists to put such questions to a person and record the answers for the plan and the build.